**Q: I keep seeing Sentry come up in discussions about AI debugging. What does the company actually do?**

Sentry is a software monitoring platform. It ingests billions of events every day and gives development teams the context they need to debug issues in production. For every error, that context is deep: stack traces, profiling data, trace connections, logs, spans and metrics. Anthropic's customer case study on Sentry, titled "How Sentry built end-to-end bug fixing with Claude Managed Agents," lists it as a medium-sized software company located in North America. The AI connection comes from Seer, Sentry's debugging agent, which uses Claude to analyze this telemetry.